With an exam coming, Marcus has spent a while dragging points around an interactive regression scatter that Claude built in his Claude.ai chat. It all seems obvious as he watches the line move, but he suspects that he is only recognizing results after seeing them. He tried covering the screen with his hand and guessing.

Claude can turn the canvas into a prediction test. Marcus continues the conversation with this request:

```
Give me a few test patterns — show me a scatter and ask me to predict what one outlier will do before I drag it.
```

Claude generates test scatters, Marcus predicts what will happen before he drags anything, and Claude tells him whether his instinct was right. The order matters here: the prediction comes first and the dragging second.